**Exactly what ends an "until plateau" run in `/claude-api hillclimb`? I need the precise rule.**

Either of two conditions ends it, and a report follows.

1. The target metric improves by less than delta, your minimum meaningful gain, for K consecutive rounds.
2. A guardrail metric regresses outside noise. Guardrails are the other metrics that the eval records, which must not get worse while you optimize the target.

K must be at least 3. Two flat rounds are too few to call a plateau, so K = 2 is not a valid setting. The second condition means a run on your Claude app can stop while the target is still improving, for example when cost per request keeps falling but accuracy drops by more than noise. Delta itself has to sit above the eval's noise floor.